**Typing that never lands in the field**

Omar is testing his first Claude Code mod, which opens a pane with a text field for naming a task. He starts typing as soon as the pane appears, and the field stays empty.

Keyboard focus is the thing to check, at two levels. First, the mod asks for focus for the pane by opening it with `focus: true`, as this JavaScript hook does for a `/gallery` command:

```javascript
on('command.run', { command: 'gallery' }, async ($) => {
  await $.ui.open({ id: 'gallery', focus: true, closeOnEscape: true })
  return {}
})
```

Second, letters reach an `Input` element, the mod's text field, only once that `Input` itself has the focus. The user moves between controls with Tab. A focused `Input` is easy to spot: its label turns bold and a cursor appears.